The thinking block from a completed tool use cycle meets one of two outcomes at the next `user` turn on the Claude API. Models that strip previous thinking blocks, such as Claude Haiku 4.5, have it dropped by the API automatically when the client passes it back. Models that keep previous thinking blocks, such as Claude Opus 4.5, Claude Sonnet 4.6 and Claude Haiku 5.5, retain it in context unless thinking block clearing, a context editing strategy, removes it.